**A mode that no longer needed bypass-permissions in VS Code**

Before May 28, 2026, one entry in the mode picker of Claude Code for VS Code showed up only with the bypass-permissions setting. Version 2.1.154 lifted that requirement, so the entry could appear without the setting, and its first activation brought an explanatory notice on the new-session screen that could be dismissed. The entry was auto mode.